**3000 highly variable genes from raw counts**

Three thousand genes are kept when the annotated atlas `adata_ref` is readied for training. Scanpy's `sc.pp.highly_variable_genes` picks them with `n_top_genes=3000`, `flavor="seurat_v3"` and `layer="counts"`, and it receives `batch_key="batch"` when `adata_ref.obs` has a batch column (`None` otherwise). Before that call, `adata_ref.layers["counts"]` is filled with raw counts, copied from `adata_ref.raw.X` where that exists and from `adata_ref.X` where it does not. The atlas is finally cut down to the selected genes:

```python
adata_ref = adata_ref[:, adata_ref.var["highly_variable"]].copy()
```

These settings come from the reference preparation step for scANVI label transfer in the scvi-tools skill, part of the bio-research plugin in Anthropic's knowledge-work-plugins repository.